A sole counsel at a software company keeps conceding different points to different customers and wants a fixed list of data terms on which to set limits.

The practice profile template of the privacy-legal plugin, in Anthropic's claude-for-legal GitHub repository, has a table for data processing agreements (DPAs) in which the company is the processor. It covers six terms, each with a standard, a fallback and a "Never" position. The template's placeholder examples for "Never" are:

| Term | Example "Never" |
|---|---|
| Audit rights | on-site without notice |
| Breach notification | windows tighter than the team can meet |
| Subprocessor changes | approval required per subprocessor |
| Data location | hard commitment to a single data center |
| Deletion on termination | immediate |
| Liability for data | uncapped |

These are placeholders rather than recommendations. The cold-start interview fills the table with his own team's positions.